Kwame writes a host application that connects to Model Context Protocol (MCP) servers from several vendors. Each vendor addresses its agent instruction files with similar-looking URIs, yet the parts mean different things, so his parser has a special case per vendor.

This inconsistency was one motivation for the MCP Skills Extension proposal (SEP-2640, created 2026-04-23). With no shared convention, several independent implementations had each invented a `skill://` URI structure, and they disagreed on the semantics of the authority, the path and sub-resource addressing. The proposal supplies one convention for skills, which are directories of agent workflow instructions. Servers SHOULD use the `skill://` scheme, with URIs in this form:

```
skill://<skill-path>/<file-path>
```

Here `<skill-path>` locates the skill directory and `<file-path>` is relative to its root. For vendors that follow this form, Kwame needs one parsing rule.